**Comparison: prompting habits to drop and their replacements for Claude Opus 5.5**

Anthropic's guidance of November 12, 2026 treats a new model as a reason to drop prompting habits built for older ones. Four pairs show the change for Claude Opus 5.5.

**One instruction at a time, versus a full description up front.** The habit to drop is feeding Claude instructions step by step. Anthropic advises saying what done looks like in the first message, which means describing the goal, the finished output, and when Claude should stop and ask. Its stated reason is that Opus 5.5 carries long, multipart work through to the end better than Opus 5 did.

**Asking for thought, versus leaving it out.** Lines like "think hard" and "think carefully" can be deleted. Opus 5.5 always thinks, and it sets the amount from the request and the effort level, the setting that controls how long it thinks. Anthropic's tests found that replies began sooner without those lines, with no clear drop in quality.

**Retyping a chart, versus attaching it.** Transcribing a chart's values was a workaround for earlier models, and Anthropic says it may no longer be needed. The recommendation for Opus 5.5 is to attach the actual chart, screenshot, or diagram.

**A general design request, versus named patterns.** In design work, Anthropic says an instruction like "avoid a generic look" tends to swap one default style for another. Listing specific patterns to avoid, such as a cream background or pill-shaped buttons, works better.